A grants manager asks Claude to run a script that totals figures across her quarterly reports. It handles the files in the folder she attached but cannot process a spreadsheet that she left on her desktop, and she wonders why.

The limit comes from the sandbox. Claude Desktop on Claude for Government runs the shell commands for Chat and Cowork in a local virtual machine, and those commands work on three things only: the folders the user has attached, a scratch area, and read-only reference material such as skill and plugin directories. They cannot work on the rest of the user's files.

Her desktop spreadsheet falls outside all three. To include it, she can move it into the folder attached to her Cowork session, or attach the folder that holds it if her administrator's **Allowed workspace folders** setting permits that folder.